Writing a postmortem for a parcel-tracking chatbot, an engineer sees three separate days in 2026 when groups of Claude API calls began failing and wants to match each to a cause.

Each lines up with a retirement on Anthropic-operated platforms, after which requests to the model fail:

| Model | Deprecated | Retired |
| --- | --- | --- |
| `claude-opus-4-20250514` | April 14, 2026 | June 15, 2026 |
| `claude-sonnet-4-20250514` | April 14, 2026 | June 15, 2026 |
| `claude-opus-4-1-20250805` | June 5, 2026 | August 5, 2026 |
| `claude-sonnet-4-5-20250929` | September 30, 2026 | November 30, 2026 |

Any code still naming these IDs needs an Active model; for Claude Sonnet 4.5 the recommended replacement is `claude-sonnet-5-6`. Partner-operated platforms follow their own schedules: Claude Sonnet 4.5 is available as a deprecated model on Amazon Bedrock (`bedrock-runtime`).